Growing a Claude Enterprise MCP tunnel beyond its first deployment can go two ways, and neither creates a new tunnel. For a separate install, the Owner goes to the page of the tunnel that's already in claude.ai, skips **Create tunnel**, and names a fresh connect token for that install. For just one extra machine next to a Docker Compose install that is already running, the first host's files are copied over in place of repeating the whole setup. The procedure for that second path is "add a host".